Making another package use a local copy of the Anthropic SDK for TypeScript starts with cloning the repository:

```sh
$ git clone https://www.github.com/anthropics/anthropic-sdk-typescript
$ cd anthropic-sdk-typescript
```

With pnpm, the developer then runs `pnpm link --global` in the clone and `pnpm link --global @anthropic-ai/sdk` in the package that needs it. Yarn users run `yarn link` in the clone, followed by `yarn link @anthropic-ai/sdk` in the other package.